**Icon MIME types required by SEP-973**

SEP-973, a Model Context Protocol (MCP) proposal created on 2025-07-15, sets two levels of format support for clients that support rendering icons. Such clients MUST support at least `image/png` and `image/jpeg` (and `image/jpg`). They SHOULD also support `image/svg+xml` and `image/webp`. SVG is scalable but requires security precautions. The proposal preserves the design as accepted, and the current MCP specification gives the authoritative list.